**Q: I asked my agent for an MCP server and `build-mcp-server` started quizzing me instead of coding. What does it want, and can I skip that?**

The skill, from the `mcp-server-dev` plugin, runs a short discovery phase before writing any code. It asks about five things:

- What the Model Context Protocol (MCP) server connects to: a cloud API, a local process, the filesystem or hardware.
- Who will use it: just you, your team, or anyone who installs it.
- Action surface size: a handful of operations versus wrapping a large API.
- User interaction needs: plain text results, structured input via elicitation, or rich UI widgets.
- Upstream auth: API keys, OAuth 2.0, or none.

Cover these in your opening message and the agent skips ahead to the recommendation.